`ToolUseBlock`, imported from `claude_agent_sdk`, is the class that Python Claude Agent SDK code uses to recognize a subagent call. For each streamed message that has content, loop over `message.content`, keep the `ToolUseBlock` instances named `"Task"` (older SDK versions) or `"Agent"` (current versions), and read `subagent_type` from the block's input.

```python
from claude_agent_sdk import ToolUseBlock

if hasattr(message, "content") and message.content:
    for block in message.content:
        if isinstance(block, ToolUseBlock) and block.name in ("Task", "Agent"):
            print(f"Subagent invoked: {block.input.get('subagent_type')}")
```